**Keeping an MCP tool search catalog current**

When a server's tool list changes, a Model Context Protocol (MCP) host using progressive discovery (on-demand tool loading through a searchable catalog) needs to re-index that catalog. The signal to do so is the server's `notifications/tools/list_changed` message. To receive it under MCP version 2026-07-28, the host opens a `subscriptions/listen` stream and sets `toolsListChanged: true`, on the condition that the server has declared `listChanged: true` for tools. The guideline is called "refresh on `list_changed`".